**`egress.mode: closed` is an internet block, not a containment guarantee**

`egress.mode: closed` limits self-hosted Claude Managed Agents sandboxes on Kubernetes to your servers and the dispatcher, the component that gives each session its sandbox pod. Data can still get out. One example is code that carries its own key or token for your server and stores data there. Complete three tasks before agents do real work: check that pings are blocked, keep sandboxes off cluster DNS, and read about the mode's other limits in the documentation in your release's archive.